**Can I type the harness hash into the state file myself?**

No. In the `/claude-api hillclimb` loop, where a Claude-powered app is changed and rescored against a fixed eval each round, one `_state.json` value is off limits to manual edits. Running the eval runner with `--approve-harness` is what produces it, and the key is `harness_sha`. The harness files themselves, for example `eval/run-eval.mjs` and `eval/grade.mjs`, are listed under a separate key, `harness_paths`.